Imagine an MCP tunnel in Claude Enterprise whose install has two added hosts, and you want a different certificate option. The replacement install can't simply be placed next to them: one added host has to be removed first. The reason is a shared ceiling. All installs combined should total at most three pods and hosts, or one of them can be refused. Those pods and hosts are called tunnel clients.